**I never filled in the audience field on our federation rule. Does that mean any JWT from our identity provider is accepted?**

An empty field still implies a specific audience. The JWT that a Linked billing back end presents to federation, in order to call the Claude API as its operator service account, has to carry the federation rule's audience, and a rule with a blank audience expects `https://api.anthropic.com`. If the rule names an audience, the JWT needs that one. Write the token to a file and set the `ANTHROPIC_IDENTITY_TOKEN_FILE` environment variable to that file, because the SDK and CLI read the federation JWT from there. The client assertion for `auth.claude.com` is a separate use with its own audience rule. Linked billing belongs to Claude Platform OAuth, which is in beta.